**I wrote careful `deny_reason` text for our users. Will people talking to Claude by voice get it?**

They won't. When your AI security server denies a request in voice mode, the voice call usually ends with a general error message, and your deny reason isn't shown.

Voice has a coverage limit as well. Inference hooks, the Claude Enterprise feature that asks your server for an allow or deny verdict, do send voice prompts and tool calls to your endpoint, but a small share of tool calls isn't sent. For that reason, don't make Inference hooks your only control for voice.